**The data-sanity gate in portfolio-rebalance-review**

The data-sanity gate is a required check that the portfolio-rebalance-review skill of Anthropic's Claude for Financial Advisors plugin runs before Step 2, drift analysis. Claude dispatches it to a subagent, `Agent(claude-for-financial-advisors:holdings-sanity)`, in the foreground with `run_in_background: false`. The subagent receives the holdings data, the reported portfolio or household value, and the sleeve structure from the investment policy statement (IPS) or model if one is on file. Should the dispatch error, be refused at the concurrent-subagent limit, or still be pending when Claude would end its turn, Claude performs the seven checks itself. Neither ending the turn nor starting Step 2 is allowed with the gate outstanding.